A developer planning a Claude-based recipe assistant may have clear goals and tests in place, yet no prompt text at all. That gap matters, since Anthropic's prompt engineering guidance assumes there is already a draft to improve. Anthropic offers a notebook that generates such a draft, linked through Google Colab. It belongs to the Claude Cookbook (repository `anthropics/claude-cookbooks`, path `misc/metaprompt.ipynb`) and is called the metaprompt recipe.